SIGTERM is the signal to send when stopping a self-hosted Claude Managed Agents (beta) worker, the process that claims sessions and runs their tool calls. First make sure that both SIGTERM and SIGINT actually cancel the worker. After sending SIGTERM, wait long enough for the worker to end an in-flight tool call and upload changed files to any memory store. Only then should a hard kill follow, because a killed process skips teardown entirely and loses memory edits that had not yet synced.